**Troubleshooting: subagent usage numbers in the TypeScript Agent SDK**

These entries concern a completed `AgentOutput`, the result that the `Agent` tool returns with `status: "completed"` when a subagent finishes.

**Symptom: `totalTokens` looks too small for a long subagent run.**
Claude Code fills both `totalTokens` and `usage` from the subagent's final API request. They are not sums over the whole run. The same scope applies to `usage.service_tier`, which is the tier string the API reported on that last request.

**Symptom: reading thinking tokens throws or yields nothing.**
The value `usage.output_tokens_details.thinking_tokens` counts how many of the final request's output tokens were thinking tokens. Both the object and the field inside it are optional, so guard each level:

```typescript
const thinking = out.usage.output_tokens_details?.thinking_tokens ?? 0;
```

Check the installed version as well. The `output_tokens_details` field needs TypeScript SDK v0.3.228 or later, the release that bundles Claude Code v2.1.228.

**Symptom: `usage.fallback_credit` never shows up.**
That optional field has a higher floor: TypeScript SDK v0.3.285 or later, which bundles Claude Code v2.1.285.

**Symptom: tool activity is missing from `usage`.**
Tool counts live in a separate object, `toolStats`. It reports `readCount`, `searchCount`, `bashCount`, `editFileCount`, `linesAdded`, `linesRemoved` and `otherToolCount`, and it may include `frameCount`. The whole object is optional on the completed result, so read it with optional chaining:

```typescript
const edits = out.toolStats?.editFileCount ?? 0;
```